Setup for Claude Managed Agents (beta) depends on the platform in use. Someone working on Claude Models on Google Cloud (Anthropic managed) or on Claude Platform on AWS completes that platform's setup steps and adjusts Claude API examples to fit. Someone calling the Claude API directly needs two things before creating an agent: a chosen method of authentication, and an account on Claude Console, available by signing up at platform.claude.com.